**A 200 response whose structured output failed**

A 200 status from the Claude API doesn't prove that structured output matched your JSON schema. Outside certain platform and feature exceptions such as Amazon Bedrock, a mismatch isn't reported as an error. `stop_details` holds nothing either: `null` in JSON, Python `None`, Ruby `nil`, Java `Optional.empty()`. The signal is the stop reason, which a stream delivers in its `message_delta` event. On models later than Claude 5.5, that value can be `schema_enforcement_failed`.